The filter `tags[claude_project][region][]=emea` tells the Usage and Cost Analytics API to return only usage whose project tag `region` has the value `emea`. A developer swaps in their own key and value but leaves `claude_project` exactly as written. Because the key and value travel in the URL, they can appear in request logs. Calling through the SDK or the `ant` CLI doesn't change that, since both place the same form in the URL. Reporting by project tag is in beta under the header `analytics-usage-cost-2026-08-24`.